**Do I have to compute active users myself?**

*For our quarterly Claude Enterprise review, I planned to roll up per-user rows into weekly actives and then guess at which features people adopt. Is there a shortcut?*

The Claude Enterprise Analytics API already provides both views. Its activity summaries report daily, weekly, and monthly active users at the organization level, together with seat counts and pending invites.

For feature adoption, look at the project, skill, and connector usage data. It gives adoption breakdowns for classic projects, the new projects experience, skills, and connectors. Both kinds of data count as engagement and adoption data, which is available on all Enterprise plans.